**Q: What does the file that defines a Claude Code plugin agent actually look like?**

It is a Markdown file with YAML frontmatter, the block of fields between the `---` lines at the top. According to the agent-development skill in Anthropic's plugin-dev toolkit, four fields are required: `name`, `description`, `model` and `color`. A fifth field, `tools`, is optional. The Markdown body below the frontmatter becomes the agent's system prompt. A shortened version of the skill's template shows the layout:

```markdown
---
name: agent-identifier
description: Use this agent when [triggering conditions]. Typical triggers include [scenario 1 in prose], [scenario 2 in prose], and [scenario 3 in prose]. See "When to invoke" in the agent body for worked scenarios.
model: inherit
color: blue
tools: ["Read", "Write", "Grep"]
---

You are [agent role description]...
```